A job that watches plugin timestamps for changes will miss removed installation settings. When a Claude Enterprise administrator deletes the organization-wide or group setting of an organization-owned plugin with the Plugins API call `DELETE /v1/organizations/plugins/{plugin_id}/installation_settings/{target}`, the plugin's `updated_at` does not move. The place to look for evidence of the removal is the Activity Feed, where the change is recorded.